Cache reads in Claude Platform's prompt caching fall into three price tiers, each a share of the model's base input price. Claude Fable 5.2, Claude Mythos 5.2, Claude Fable 5.1 and Claude Mythos 5.1 are charged 2.5%. Claude Opus 5.6, Claude Opus 5.5, Claude Sonnet 5.6 and Claude Sonnet 5.5 are charged 5%. Other models are charged 10%, and Claude Fable 5 is among them, at $1 per million tokens against its $10 base input price.